To read a response header such as `request-id` from a Claude API call in Python, you need the HTTP response itself. The Anthropic Python SDK provides it when the call goes through `.with_raw_response`, which exists both on the client and on resources such as `messages`. Headers come from `headers.get()`, and calling `parse()` afterward yields the same message object as an ordinary `messages.create()` call.

```python
from anthropic import Anthropic

client = Anthropic()

raw = client.messages.with_raw_response.create(
    model="claude-opus-5-6",
    max_tokens=1024,
    messages=[{"role": "user", "content": "Hello"}],
)

request_id = raw.headers.get("request-id")
message = raw.parse()
```